Customize → Connectors is the place in Claude Cowork where connectors are set up. A connector lets Cowork work directly with one of your systems, such as Salesforce or Google Drive, and Cowork is more powerful when it has that direct link. Permissions and access stay under your control when a system is connected.